A network administrator at a manufacturer runs an inventory tool server that is reachable only inside the company's private network. Developers want their agent to call it, and she is unsure whether hosting the sandbox themselves is what solves that.

The feature she needs is MCP tunnels, which Anthropic provides with Claude Managed Agents. MCP tunnels let teams connect Claude to Model Context Protocol (MCP) servers that run inside their private network.

The two features answer different questions. Self-hosted sandboxes control where the agent's code executes. MCP tunnels control how Anthropic reaches MCP servers in the customer's network. According to Anthropic, the pair gives a team the ability to control exactly what stays inside its boundary.